Background sessions in Claude Code received two changes in version 2.1.290. A session that is waiting on a scheduled wakeup (`/loop`) is now left running through updates and low memory, because restarting it or shutting it down could silently lose the wakeup. In addition, three commands sent from `claude agents` to a busy background session apply right away, without a confirmation, instead of when the turn ends:

```
/model
/effort
/rename
```